A single customer service agent and an orchestrated multi-agent research system differ in scale, yet Anthropic holds them to the same guiding priorities. Designs must be modular, observability must be comprehensive, and success metrics must be clear and tied directly to business outcomes. Anthropic calls this set of three the "North Star" for agent builders in its guide "Building effective AI agents."